# Design note: where a listener's decisions are made

Listeners in the email-agent demo of Anthropic's claude-agent-sdk-demos repository are event-driven TypeScript scripts. Each one watches for a specific event, incoming email for example, and runs its custom logic once its conditions hold. Those conditions can be tested in two places, both inside the `handler` function.

**Plain code comes first.** The configuration type, `ListenerConfig`, names the event but contains no filter fields. A handler therefore decides for itself whether the event concerns it, and returns early if not, before it calls any method on `context` (the `ListenerContext` of available actions):

```typescript
if (!email.from.includes("example@email.com")) return;
```

**A subagent handles what string matching can't express.** `context.callAgent<T>(options)` sends a prompt to a subagent and returns `Promise<T>`, a structured response. The options have this shape:

```typescript
export interface SubagentOptions<T = any> {
  prompt: string;
  schema: {
    type: "object";
    properties: Record<string, any>;
    required?: string[];
  };
  model?: "opus" | "sonnet" | "haiku";
}
```

The `prompt` is the text sent to the agent. The `schema` is a JSON Schema describing the reply, and its top level is always `type: "object"` with `properties`, plus a `required` array when some keys must be present. Handler code can then branch on named fields of the result.

The `model` field is optional. When a listener omits it, the call defaults to haiku, a default chosen for speed, and a listener can request `"sonnet"` or `"opus"` instead.

Placing the early return above the `callAgent` call means the subagent is invoked only for emails that pass the code-level check.